**`max_tokens` as the cause of a cut-off tool-use response**

`max_tokens` is a Claude API request parameter that limits a response, and it is also the name of the stop reason reported when that limit is hit. During tool use, reaching the limit cuts Claude's response off. The remedy is to retry the request with a higher `max_tokens` value. A request that was truncated with `max_tokens` set to 1024, for example, goes out again with a number above 1024.